A style guide that Claude should consult for months and a draft needed for one afternoon call for different lifetimes. The style guide can be uploaded with no expiry, and it then remains until someone deletes it. The draft can be given an expiry, so that it remains until deletion or until that time arrives, though expiry doesn't guarantee deletion. In the Claude Files API, the choice comes down to whether the upload includes the optional `expires_in_seconds` parameter.